Reviewing a pull request for a veterinary clinic's scheduling assistant, a senior engineer spots two problems. Her colleague wanted the Claude Managed Agents agent to have another model to consult mid-turn, so he put an `advisor` block at the top level of the agent config and gave it only a `type`.

The advisor setting belongs one level deeper, nested inside the `multiagent` object. It also has two fields: `type: "enabled"` and a `model` field for the advisor's model. The corrected shape is:

```
multiagent: {
  type: "multiagent_20261001",
  advisor: {
    type: "enabled",
    model: "<advisor model ID>"
  }
}
```

The agent's own `model` remains a top-level field on `POST /v1/agents`, next to `system` and `tools`. The `model` inside `advisor` is a separate field, so the reviewer should expect to see both in the finished config.